**`x-claude-code-agent-id` and `x-claude-code-parent-agent-id` headers**

These two headers started appearing on API requests from Claude Code subagents in version 2.1.139 (May 11, 2026):

```
x-claude-code-agent-id
x-claude-code-parent-agent-id
```

The release made a matching change to OpenTelemetry (OTEL) tracing. Spans named `claude_code.llm_request` gained two attributes, `agent_id` and `parent_agent_id`. On May 19, 2026, version 2.1.145 added the same pair of attributes to `claude_code.tool` spans.